**The `Standard` row**

`Standard` is the first row of the meta block, the six-row description attached to a math check made with the `k12-check-for-understanding` skill in Anthropic's `k12-teacher-skills` repository. It holds the statement of the math standard exactly as it was retrieved in Step 2 of the skill, along with the standard's code. The skill's math reference, `references/math.md`, says the statement is "never paraphrased." Claude is to copy the retrieved wording into this row unchanged.